**I set `token_lifetime_seconds` to 600 on my Anthropic federation rule, expecting my JWT-SVIDs to last ten minutes. Nothing changed. Why?**

That field governs a different token. Workload Identity Federation for the Claude API involves two: the JWT-SVID, which is the identity token SPIRE issues to your workload, and the Anthropic access token that the token exchange returns. `token_lifetime_seconds` sets the lifetime of the access token only, so `600` gives you a ten-minute access token.

The JWT-SVID's lifetime is configured in SPIRE, through `default_jwt_svid_ttl` or an override on a registration entry. You don't need to write renewal logic for the access token, because the Anthropic SDK refreshes it automatically before it expires.